**Q: I'd like two Google Cloud connections in the same Claude Tag bundle, both reaching Cloud Storage. They use different service accounts, so they shouldn't clash, should they?**

They do clash. A bundle is what you attach to give Claude its connections in Slack, and in Claude Tag's federated agent access no two Google Cloud connections in one bundle can cover the same host under **Allowed hosts**. Different providers or service accounts make no difference.

Wildcards count toward the overlap. `*.googleapis.com` covers every subdomain, including `storage.googleapis.com`, but not `googleapis.com` itself.

The limit concerns hosts, not providers. You can connect the same workload identity provider again with different hosts, or connect it in another bundle.